**Three object types in Claude Platform WIF administration**

*I assumed WIF admin on Claude Platform was only about service accounts. Am I missing something?*

Service accounts are one of three kinds of object. WIF administration on Claude Platform also covers federation issuers and federation rules. How to manage all three is described on one page, `https://platform.claude.com/docs/en/manage-claude/wif-admin-api.md`, which belongs to the documentation for the Admin API, the platform's organization management API. If you are planning automation around WIF, scope it for issuers, rules and service accounts, and use that page for the specifics of each.